A developer at a publishing house has gathered a list of `claude_file_` IDs from a chat in the company's Claude Enterprise organization. These are draft layouts that Claude gave an editor. He has built careful sequencing so that the files go strictly before the chat, and his job aborts whenever a file is not found.

Neither precaution is needed. The Compliance API's Delete file endpoint accepts those collected IDs either before or after the chat is deleted. Only the collection step, through Get chat messages, has to come first. Delete file also answers 404 for a file that is already deleted, so that response is an expected result for a file that went away with its chat.

The behavior that does deserve care is sharing. Delete file removes the file even when another chat or project uses it, and the deletion is permanent.